**When forcing a tool call fails through the OpenAI SDK**

Forcing a tool call is not always possible when an official OpenAI SDK is pointed at the Claude API. On some Claude models, Anthropic's OpenAI SDK compatibility layer answers with a 400 error if the request demands a call with `"required"` or singles out a named function. Both forms are values of the `tool_choice` field. The replacement value for the affected models is `"auto"`.